**Decision guide: fast mode isn't running in a TypeScript Agent SDK session**

Start with `fast_mode_state` on `SDKResultMessage`, which is `"on"`, `"off"` or `"cooldown"`. Then read `fast_mode_disabled_reason` (Claude Code v2.1.219 or later). That code identifies the check that blocked fast mode, so an app can display it instead of re-deriving availability.

**Is the state `"cooldown"`?** The session hit a fast mode rate limit. No reason code comes with this state, and Claude Code turns fast mode back on when the cooldown expires.

**Is the code `sdk_opt_in_required`?** The fix is in your code. Pass `fastMode: true` in the `settings` option or through `applyFlagSettings()`.

**Does the code point at the account or organization?**

- `free`: the paid subscription or usage credits that fast mode requires are missing.
- `extra_usage_disabled`: the account has usage credits turned off.
- `preference`: the organization disabled fast mode.
- `model_not_allowed`: either the organization's `availableModels` allowlist omits the fast mode model, or the provider refused fast mode for the session's model.

**Does it point at the provider or environment?**

- `not_first_party`: the session runs on a provider with no fast mode.
- `disabled_by_env`: `CLAUDE_CODE_DISABLE_FAST_MODE` is set, or fast mode isn't offered in the model's region on Google Cloud's Agent Platform.

**Did the availability check give no answer?**

- `pending`: the check hasn't completed yet.
- `network_error`: the check couldn't reach `api.anthropic.com`.
- `unknown`: Claude Code couldn't determine availability.

**Is there no code and no cooldown?** The field is left out when nothing blocks fast mode. An individual request may still run at standard speed, so an absent code doesn't prove that the request ran in fast mode.